Higher-quality work and workflows that used to be impractical account for some of the most important gains from an agentic AI rollout, beyond hours saved. Speed, on the same view, comes from having clear guardrails, approved connectors and explicit expectations about human validation, which let a company go faster rather than slower. Both arguments were made by Joel Hron, CTO of Thomson Reuters, in advising large enterprises on deploying Anthropic's Cowork.